**Q: I'm new to auto mode in Claude Code. Which everyday actions go through without getting blocked?**

Auto mode has a classifier model review actions so that you don't have to. Among the things it allows by default:

- file operations locally, inside your working directory
- installing the dependencies your lock files or manifests declare
- reading `.env` and sending credentials to the API they match
- HTTP requests that only read
- deleting the exact jobs Claude created earlier in that same session
- reading, reviewing, or writing security-related code, configs, and threat models when that's part of your task
- messages between agents cooperating in one multi-agent session
- Claude in Chrome navigating to localhost, a trusted internal domain, or a URL you named